The inbox-manager skill in Anthropic's Small Business plugin passes along its own findings when it hands an email to another skill. Besides the thread itself, it tells Claude to include three things it already knows: which triage bucket it had put the item in, any deadline or amount it extracted, and whether anyone at the business already replied. The stated purpose is that the work is not repeated.